**Same-scope name collisions in Agent Skills**

A same-scope collision happens when an Agent Skills client (an agent or development tool that loads skills) finds two skills with one `name` at the same level. One example is a `code-review` skill in `<project>/.agents/skills/` and another `code-review` skill in `<project>/.<your-client>/skills/`, both of which are project-level. Either first-found or last-found is an acceptable way to resolve it, provided the client picks one and applies it consistently. Whenever any collision occurs, the client should log a warning so the user learns that a skill was shadowed.